**Design note: how an organization governs Claude plugins**

On Claude Team and Enterprise plans, an organization-managed plugin is one that an owner distributes through a plugin marketplace or approves for the organization library after a user publishes it. It is a separate category from plugins that colleagues share with one another, which appear under Shared with you.

*No member edits.* Members can't edit an organization-managed plugin, which keeps shared tooling consistent across the team.

*Three ways to offer a plugin.* An available plugin shows up on the Discover tab, and members add it themselves. A plugin installed by default can be turned off by a member who doesn't need it. A required plugin can't be turned off or removed, and that holds in Claude Code as well, where it can't be disabled.

*Review as a gate.* If the organization requires review, an owner or someone with permission to review requests checks each submitted plugin before publication. The submitter's preferred way of offering it arrives preselected, but only as a proposal that the reviewer can change. The reviewer also sets the audience: everyone or specific groups.

*Without review.* If review isn't required, a published plugin goes into the library, where everyone in the organization can install it. Security scanning, when turned on, holds the listing back from others until the plugin passes, usually a matter of a few minutes.

*Per-group catalogs.* Enterprise admins may customize which plugins each group can get, so two colleagues in different groups may browse different catalogs. A group's assigned plugins appear in chat, in Cowork, and in Claude Code sessions signed in with the same Claude account.